# Decision Guide: Search First, or Look Up by Identifier?

Two of the MCP connectors documented for Anthropic's Prior Authorization Review Skill (in the anthropics/healthcare GitHub repository) pair a search tool with a tool that retrieves one record by its identifier. The choice depends on whether the identifier is already known.

**The trial's NCT ID is known.** An NCT ID identifies a specific trial. Pass it to `trials_details` in the Clinical Trials connector to get comprehensive information, including eligibility criteria, outcomes, study design and contact information.

**Only the subject of the trial is known.** Use `trials_search`, which queries ClinicalTrials.gov by condition, intervention, sponsor, location, status or phase. It also supports geographic radius search, which suits a question about trials near a given place. Expect at most 100 results, sorted by most recently updated.

**The provider's NPI is known.** An NPI is the 10-digit number by which a specific provider is looked up. The NPI connector's `npi_lookup_provider` takes that number and returns demographics, addresses, specialties and identifiers.

**Only a name, place or specialty is known.** Turn to `npi_search_providers`, which searches by name, location, specialty or organization. Wildcards are supported, and results can be restricted to individuals (NPI-1) or to organizations (NPI-2).

| Connector | Without an identifier | With an identifier |
|---|---|---|
| Clinical Trials | `trials_search` | `trials_details` |
| NPI | `npi_search_providers` | `npi_lookup_provider` |